# Code review: decoding header values in an MCP server (Python)

This function, from a Model Context Protocol (MCP) server on the Streamable HTTP transport, reads header values mirrored from the request body under SEP-2243 (created 2026-02-04, Final). Clients wrap encoded values between `=?base64?` and `?=`.

```python
import base64

def read_value(v):
    if v.lower().startswith("=?base64?"):
        try:
            return base64.b64decode(v[9:-2], validate=True).decode()
        except ValueError:
            return v
    return v
```

**Comment 1: remove `.lower()`.** The prefix counts only in lowercase. `=?BASE64?SGVsbG8=?=` is a literal value, yet this code decodes it.

**Comment 2: check the suffix.** `=?base64?SGVsbG8=` lacks `?=`, so it is a literal and decoding should not be attempted. The missing-prefix case is already right: `SGVsbG8=` is returned untouched even though it looks like Base64.

**Comment 3: do not swallow decode errors.** A fully wrapped value with invalid characters, such as `=?base64?SGVs!!!bG8=?=`, does not fall back to a literal. The server MUST reject it with HTTP 400 and the `HeaderMismatch` error code.

**Comment 4: pick the right code.** SEP-2243 lists `-32001`, but PR #2907 reassigned `HeaderMismatch` to `-32020` after the SEP became Final. A server targeting the current specification returns `-32020`.

```python
def read_value(v):
    if v.startswith("=?base64?") and v.endswith("?="):
        # On ValueError the caller returns 400 with code -32020
        return base64.b64decode(v[9:-2], validate=True).decode()
    return v
```

**Comment 5: decoding is only the first step.** With the fix, `=?base64?SGVsbG8=?=` yields `"Hello"`, and the server then validates that decoded value against the request body.